"Not sooner than October 7, 2027" is the retirement commitment for Claude Haiku 5.5, and Claude Fable 5.2 carries one of not sooner than November 9, 2027. Anthropic publishes commitments of this kind, together with lifecycle status, for every Claude model. A developer still running an older model and planning a migration finds them in the Claude Platform docs on the page called Model deprecations.